If an Android build starts failing after the Zoom Video SDK has been upgraded, four things deserve another look. Two of them are conflicts among dependencies and the project's packaging options. The other two are its keep rules and the packaging configuration for each ABI, short for application binary interface. The list is given by the Zoom plugin for Claude, a partner-built plugin in Anthropic's knowledge-work-plugins repository, whose Android common-issues guide labels the case "Build problems after SDK upgrade".